# Troubleshooting: a read-only folder changed during a Claude Desktop SSH session

**Symptom.** An `allowedWorkspaceFolders` entry has `mode` set to `ro`, yet files under it changed during an SSH remote session, where Claude Code runs on the remote host.

**Check the Claude Desktop version.** From 2.31226.0 onward, Claude Desktop gives Claude Code on a Linux or macOS host permission rules that deny edits under the path. Earlier versions allow the folder without making it read-only.

**Check the operating system.** On a Windows host, the session doesn't enforce `mode`.

**Check the entry.** Enforcement is also off when the entry is, or contains, the SSH user's `~/.claude` folder, as `~` does. List narrower folders.

**Check for managed settings on the host.** A Linux or macOS host with its own Claude Code managed settings makes Claude Code ignore the rules and their accompanying sandbox settings, unless those managed settings set `parentSettingsBehavior` to `"merge"`. Where the rules are ignored, Claude Desktop 18.19841.0 or later applies `mode` to Claude's file tools only. With `"merge"`, host values win conflicts, so `sandbox.enabled` set to `false` there leaves shell commands unsandboxed.

**Check who wrote.** Programs such as these can still change the folder:

- Shell commands on a host where the sandbox doesn't run
- MCP servers on the host
- Hooks from Claude Code's host configuration or from copied plugins
- Mods in plugins installed on the host
- The session's terminal, including commands that Claude runs in it
- Claude Desktop and Claude Code, which can create git worktrees inside the folder

**Fix for folders that must not change.** The rules are Claude Code's checks on Claude's own actions, and they don't bind the SSH user or other programs under that account. Remove the SSH user's write access with the host's file permissions.